# Decision Guide: Which Part of the Bio-Research Plugin Fits the Task?

Anthropic's Bio-Research plugin gives Claude skills (analysis workflows) and MCP servers (data sources and tools) for life science research. Find the situation below that matches yours.

**You have an idea to pitch, a project that is stuck, or a strategic decision to evaluate.** Choose the Scientific Problem Selection skill. It builds on Fischbach & Walsh's framework to make research problem selection systematic, and its 9 skills address ideation, risk assessment, optimization, decision trees, adversity planning and synthesis.

**You need to know what has been published.** Follow the literature review workflow. It finds papers in the literature database, retrieves full text by way of journal access, and makes figures with the scientific illustration tool.

**You are looking for compounds and targets.** Follow the drug discovery workflow, which looks up bioactive compounds in the chemical database, prioritizes targets using the drug target database, and then reviews clinical trial data.

**Your single-cell omics data needs integration, batch correction, label transfer or multi-modal analysis.** Choose the scvi-tools skill. This deep learning toolkit covers the scVI, scANVI, totalVI, PeakVI, MultiVI, DestVI, veloVI and sysVI models.

**Your lab instruments produce output files that you want in Allotrope Simple Model (ASM) format.** Choose the Instrument Data to Allotrope skill. It accepts PDF, CSV, Excel and TXT files and supports 40+ instrument types. Cell counters, spectrophotometers, plate readers, qPCR and chromatography systems are all on its list.